**Q: Product wants to quote our eval score as "what users will see" from our Claude API helpdesk bot. I'm uneasy. How can I check that cheaply?**

Take a handful of eval cases and set them beside real production traffic. You are checking for a realistic distribution, meaning that the cases resemble what users actually send. You might find that the cases are mostly billing questions while live traffic is mostly login trouble. If an obvious divergence like that turns up, name it up front, ahead of the score, so that readers can calibrate how far the result transfers to production. Compare the interaction shape as well: single-turn cases versus long multi-turn or agentic sessions.